Wording alone is weak evidence when a project description reads "Claude Models on Google Cloud" and omits the parenthetical, since that phrase spans both the "(Anthropic managed)" and the "(Google managed)" offering. Technical details are more telling. If requests travel to `aiplatform.googleapis.com` or another host with `aiplatform` in it, if the client class has `Vertex` in its name (`vertex` for Go), or if permissions rest on Google's own Vertex AI roles, the project is using Claude on Google Vertex AI. When none of these checks settles it, ask the project's owner.